A rep assumes that the email Claude just drafted is exactly what his prospect will receive from a sequence. The Common Room plugin's compose-outreach skill has Claude explain what is really sent.

If the sequence uses RoomieAI prompts, Claude fetches each contact's draft with commonroom_get_message_drafts, up to 10 contacts per call, and compares it with the hook chosen for the outreach. It proposes edits that work the hook in while keeping the admin's prompt and voice. Claude shows the final snippets and says two things about them. They fill RoomieAI slots in the sequence's own template, not the whole email, and the edits stay on the contact and are used in later enrollments too.

If the destination has no RoomieAI prompts, Claude says that the sequence's existing content is sent, not the drafted email.